When Claude works in a Slack channel or across a Slack workspace, the connectors, Plugins, repositories, credentials, and domains that it can use may be grouped together under one name. Claude Tag calls that named set of access a Bundle. Developers who create one through the beta Create Bundle endpoint of the Claude Tag API receive it back as an object named `BetaClaudeTagBundle`.